While moving a podcast show-notes tool to AWS, a developer switched clients and reached the config line that names the model. The plan was to type the model's bare name and move on.

That string needs an addition. On Claude in Amazon Bedrock's `bedrock-mantle` endpoint, which serves the Messages API, each model ID begins with the provider prefix `anthropic.`. Claude Opus 5.5 is therefore `anthropic.claude-opus-5-5`, Claude Sonnet 5 is `anthropic.claude-sonnet-5`, and Claude Haiku 4.5 is `anthropic.claude-haiku-4-5`. The prefixed ID goes in the `model` field, and the request body otherwise has the same shape as on the Claude API. With the Python SDK:

```python
from anthropic import AnthropicBedrockMantle

client = AnthropicBedrockMantle(aws_region="us-east-1")

message = client.messages.create(
    model="anthropic.claude-opus-5-5",
    max_tokens=1024,
    messages=[{"role": "user", "content": "Write show notes for an episode on urban beekeeping."}],
)
```